**Q: For account-level inbound block rules in Zoom Phone, my understanding is that only the update call takes a rule ID in the path. Can you confirm?**

Confirmed. The Zoom Phone API updates one account-level inbound block rule with PATCH `/phone/inbound_blocked/rules/{blockedRuleId}` (`UpdateAccountLevelInboundBlockRule`). The other three account-level rule operations use `/phone/inbound_blocked/rules` with no ID in the path: GET lists the rules (`ListAccountLevelInboundBlockRules`), POST adds a rule (`AddAccountLevelInboundBlockRules`) and DELETE deletes a rule (`DeleteAccountLevelInboundBlockRules`).

The update ID ends in the singular "Rule" and the other three end in "Rules". The Phone reference of the partner-built Zoom plugin for Claude (anthropics/knowledge-work-plugins) lists all four under the Inbound Blocked List tag.